`docker compose run --rm setup <subcommand>` is the Compose way to launch the setup component for MCP tunnels on Claude Platform, which are in research preview. The operator replaces `<subcommand>` with `init` or `renew-cert`:

```bash
docker compose run --rm setup renew-cert --output dir:/path
```

Helm deployments work differently. There the operator relies on the chart's hooks and CronJobs to run the same `setup` binary from the `mcp-proxy` image.